# A conversation about showing a subagent's draft

*Two developers are working on a Python tool built on Claude Managed Agents (beta, header `managed-agents-2026-04-01`). Their multiagent session delegates research to a subagent.*

**Mara:** Our session-level stream already shows live text. Can I filter it for the researcher's fragments?

**Ilan:** They won't be there. A connection previews just the thread it reads, and the session-level stream reads the primary thread. Previews from child threads never get cross-posted. You need the researcher's own thread stream.

**Mara:** How do I find its thread?

**Ilan:** List the session's threads and check `parent_thread_id`. The primary thread has null there, and a child has a value. With one subagent, the first match is enough.

```python
child_thread = next(
    thread
    for thread in client.beta.sessions.threads.list(session.id)
    if thread.parent_thread_id is not None
)

with client.beta.sessions.threads.events.stream(
    child_thread.id,
    session_id=session.id,
    event_deltas=["agent.message"],
) as stream:
    for event in stream:
        match event.type:
            case "event_delta":
                print(event.delta.content.text, end="")
            case "agent.message":
                print()
                for block in event.content:
                    if block.type == "text":
                        print(block.text, end="")
                print()
            case "session.thread_status_idle":
                break
```

**Mara:** Why print the text a second time on `agent.message`?

**Ilan:** Each `event_delta` is a best-effort fragment, and some can be dropped under load. The buffered `agent.message` is complete and authoritative, so its text blocks are what we trust.

**Mara:** And the `break`?

**Ilan:** `session.thread_status_idle` is emitted when that thread finishes its turn and goes idle, so it ends the loop. One caution: if we connect after a model request has begun, we get no deltas for that in-flight message, and they can't be requested again.